The per-session secret on a work item is what allows a self-hosted Claude Managed Agents worker (beta) to mount that session's memory stores. With `run()` (`Run()` in Go), the polling worker holds the secret already. A webhook handler is different, since it claims items itself and must forward the value to `handle_item()`. The argument is `work_secret` in Python, `workSecret` in TypeScript, and `WorkSecret` in Go. In Python:

```python
await client.beta.environments.work.worker(workdir="/workspace").handle_item(
    work_id=work.id, environment_id=environment_id, session_id=work.data.id,
    environment_key=environment_key, work_secret=work.secret,
)
```